**Why Claude may not use a channel's repository or instructions in Slack**

Claude replies in your channel, yet the repository or instruction configured for that channel has no effect, and an occasional thread notice says so. This happens when the channel is shared across workspaces in a Slack Enterprise Grid. There Claude Tag, Claude's Slack app, is limited to the organization's default access and settings. It answers at all only if all of the channel's workspaces belong to a single Claude organization and no admin has switched Claude off for channels of this kind.